An online bookstore runs several assistants built at different times, on Claude Opus 4.6, Claude Sonnet 4.6, Claude Opus 4.5 and Claude Haiku 4.5. All of them call a catalog search function. The developer wants a small lookup of fixed per-request overhead for the cost dashboard.

The overhead is the system prompt that the Claude API automatically includes to enable tool use. Assuming at least one tool in `tools`, two rows are enough, split by the `tool_choice` setting:

| Models | `auto` or `none` | `any` or `tool` |
| :-- | :-- | :-- |
| Claude Opus 4.6, Claude Sonnet 4.6 | 497 tokens | 589 tokens |
| Claude Opus 4.5, Claude Sonnet 4.5, Claude Haiku 4.5 | 496 tokens | 588 tokens |

Claude Sonnet 4.5 shares the second row but is retired except on Amazon Bedrock (bedrock-runtime). These counts exclude the tokens of the catalog function's definition and of `tool_use` and `tool_result` blocks.